**CLAUDE.md files in an organization's Claude Code rollout**

CLAUDE.md files hold documentation that helps Claude Code understand a codebase and its coding standards. An organization can deploy them at multiple levels, from a file in each repository up to an organization-wide CLAUDE.md. Investing in this documentation is a recommended practice for organizations deploying Claude Code, and creating a CLAUDE.md in your repositories is part of setting up shared configuration for a team.